Claude Code's auto mode, in which a classifier blocks potentially harmful agent actions in place of per-command approval, is Anthropic's answer to the speed-versus-safety tradeoff in agentic coding. As Anthropic described it in August 2026, reviewing every command keeps a human in the loop but turns into the bottleneck once sessions stretch to hours or multiply in parallel. Skipping permission checks entirely is faster, yet it is how prompt injection, scope drift and the occasional deleted production resource get through. Anthropic says auto mode closes most of that gap.